# Briefing: "S2S OAuth with Redis Caching (Production Pattern)"

**What it is.** This is a code example inside the oauth skill of the Zoom plugin. The plugin is partner-built, is made for Claude, and lives in Anthropic's knowledge-work-plugins GitHub repository, where its README says that it helps with planning, building and debugging Zoom integrations. S2S abbreviates Server-to-Server.

**What it claims.** By its own description, the example is a production-ready Server-to-Server OAuth implementation with Redis token caching and auto-refresh middleware.

**How it is layered.** Four parts sit in sequence:

1. An Express app receives the request.
2. The `tokenCheck` middleware handles token management automatically.
3. A Redis cache holds the token, with expiration based on a TTL, or time to live.
4. The Zoom API routes come last and are protected.

**What it needs.** One command installs the five Node.js dependencies:

```bash
npm install express redis axios query-string dotenv
```

Each package has a visible job in the code. `express` runs the app and its routers, and `redis` supplies the cache client. `axios` makes the HTTP calls to Zoom, `query-string` encodes the form body of the token request, and `dotenv` is loaded at the top of `index.js`.

**What it exposes.** The app puts `tokenCheck` in front of two routers, `/api/users` and `/api/meetings`, and it listens on port 8080 unless `PORT` is set in the environment.